**Worked example: replacing Claude Opus 4.5 on Microsoft Foundry**

A team runs Claude Opus 4.5 (`claude-opus-4-5`) through Claude in Microsoft Foundry. The model is deprecated, and they are considering Claude Opus 5.6.

**Step 1: find the deadline.** Anthropic's model deprecation dates hold on Foundry. The team also reads Anthropic's deprecation history, because that is where a date particular to Foundry would be listed if the model had one.

**Step 2: compare context windows.** Opus 4.5 is one of only two Foundry models limited to 200k tokens, the other being Claude Haiku 4.5. All remaining available models, Opus 5.6 among them, offer 1M tokens.

**Step 3: check retention before deploying.** Opus 5.6 is a Covered Model, a category that requires 30-day data retention unless the customer qualifies to use it with zero data retention. A customer needing zero retention would ask its account team about qualifying.

**Step 4: update the code.** Claude Code can carry out the migration from this command:

```text
/claude-api migrate this project to the latest Claude Opus model
```

**Step 5: verify the `model` parameter.** Foundry requests identify a deployment, the model instance created in the Foundry portal. If the team keeps the default name, the value is the model ID, `claude-opus-5-6`. If they name it `my-claude-deployment`, that string goes in `model`. Custom names are useful for managing different configurations, versions or rate limits.